**What is reported when a session declines a peer message**

When one session sends a message to another and the receive-side policy of the target session declines it, versions of the Claude Agent SDK for TypeScript before 0.3.238 emitted no lifecycle frames for that message. Version 0.3.238 changed this: a declined cross-session peer message began reporting a terminal state. Code that follows `command_lifecycle` frames sees that state under the name `refused`.